Before a Claude Enterprise organization calls the Bundles endpoints of the Claude Tag API (beta), it needs an Enterprise Admin API key set in `ANTHROPIC_API_KEY`. What the key may do with Bundles, the named sets of access attached to Slack channels and workspaces, depends on its scopes. Reading, such as listing Bundles, calls for `read:claude_tag`. Making a change, such as attaching one, calls for `write:claude_tag`.